A marketing director wants to try Claude with the campaign team alone, in one Slack channel, before anyone else gets it.

Claude Tag supports this pilot through its per-scope switches, which turn Claude on or off for a channel, a workspace, or the whole organization. An administrator works under **Claude's access > Channels**:

1. On the **Slack** page, turn off **Respond in all channels** at the top of the **General** tab.
2. Reset any workspace or channel that overrides it by clicking **Use inherited setting** on its page.
3. Open the campaign channel's page and turn on **Enable Claude Tag in this channel** at the top of its **General** tab.

One-to-one DMs, guest channels, and shared channels need more than these switches. The method is unavailable if the **Slack** page shows **Respond in channels** instead.